How many key fetches in a row have failed for an Anthropic federation issuer since the last success, when a fetch last completed successfully, and when the next one is due are all readable through the Anthropic Terraform provider. The answers are `consecutive_failures`, `last_fetched_at` and `next_poll_at`, and the last of these is null while polling is paused. They are grouped in the `poll_status` block of `anthropic_federation_issuer`.

```hcl
output "next_poll_at" {
  value = data.anthropic_federation_issuer.idp.poll_status.next_poll_at
}
```